**I've heard that some customers are told to stay away from linked billing for compliance reasons. Is that accurate?**

Yes. Anthropic says that customers who need HIPAA, FERPA, or customer-managed key coverage shouldn't link. Linking here refers to the linked billing beta announced on November 17, 2026, in which a customer connects its Claude Platform organization to a product built on the Claude API so that the product can bill usage to the customer. Linked requests run in the product's organization, where the product's data retention and encryption keys apply and the customer's own arrangements don't. A customer with any of those three coverage needs should leave its organization unlinked.